**Q: Owner of an Enterprise org here. My analysts say Skills don't show up for them in Claude. Which setting am I missing?**

On Enterprise plans there are two switches, and members won't see Skills until both are on. An Owner must turn on code execution and also Skills for the organization. Enabling only one of them leaves Skills hidden.

To find the two switches, open Organization settings, search for "Skills", and click the first result. After both are on, individual members can manage their own skills.

If your analysts are looking for the Claude for Financial Services Skills specifically, those are in research preview and limited to Claude for Financial Services users who sign up on the waitlist. Enterprise customers should contact their account manager for priority access.